**Is saying No about end users enough for a single EFS profile?**

*Our answer to the end-user question for Enterprise Frontier Safeguards is No. I take that to mean one user profile handles the whole app. Correct?*

That answer meets only one of two conditions. For a single user profile to cover an entire application under Enterprise Frontier Safeguards (EFS), you must answer No to the question about your end users, and you must also hold the key and bucket. If both are true, one profile approved for the whole application is what you need.

There is a limit attached: use that profile only with that key and bucket. This path is for Claude Platform. On a cloud platform, including Claude Platform on AWS, ask your account team before creating any user profiles.